During a long debugging session in Claude Code, a backend engineer named Sam keeps pasting terminal excerpts into a team chat so that his manager can follow along. The excerpts are stale minutes after he sends them.

Claude Code can publish its session output as an artifact, which here means a live interactive page at a private URL. The page updates in place as the session continues, and Sam can share it. For his case, an investigation timeline that fills in as Claude works would replace the pasted excerpts. He asks Claude to publish one and then shares it with his manager.

The same feature suits other work, such as a pull-request walkthrough with annotated diffs or a dashboard built from session data. Artifacts are available in Claude Code on every plan that includes Claude Code.